**Q: So launch-your-agent starts my Managed Agent on an Opus model unless there's a speed or cost reason not to. Correct?**

A: Correct. Anthropic's launch-your-agent skill tells Claude to default a Claude Managed Agents agent to the newest Opus-class model. It reaches for a Sonnet-class model when speed or run cost matters more for the use case, for example with high-frequency runs, latency-sensitive paths, or a founder who asks for something cheaper or faster. To see which models are available, it calls `GET /v1/models`. In the command below, `$BASE` is `https://api.anthropic.com/v1`, and the first four items of the `H` array supply the `x-api-key` and `anthropic-version` headers:

```bash
curl -sS "$BASE/models" "${H[@]:0:4}" | jq -r '.data[].id'
```